Priya builds a tutoring assistant on Amazon Bedrock. After a semester of experiments she has several memory stores that nobody uses, and she has been tracking them in a spreadsheet column labelled "ignore". She wants them gone for real.

The Claude API has a beta endpoint on Amazon Bedrock for this, called Delete a Memory Store. It uses the HTTP method DELETE on this path:

```
DELETE /anthropic/v1/memory_stores/{memory_store_id}
```

Priya replaces `{memory_store_id}` with the ID of the store she wants to remove and sends one DELETE request for each store. Because deleting a store can't be undone, she checks every row of her spreadsheet against the ID in the request before she sends it.